# Worked Example: Reviewing a Zoom Video SDK Prototype

Suppose a developer is building a custom video app on the Zoom Video SDK and reviews it against the preflight runbook in the partner-built Zoom plugin of Anthropic's `knowledge-work-plugins` repository. The scenario is illustrative, and the rules applied in it come from the runbook.

She begins with the join flow. The prototype's form asks for `meetingNumber`, and the backend creates resources via `/v2/meetings` so that users can join. The runbook's wrong-path detector flags both. Asking for `meetingNumber`, like using `join_url`, means that the implementation is not in the Video SDK flow, and creating resources through `/v2/meetings` for joining places it on the REST/Meeting path. She rebuilds the flow so that clients join by topic.

Next she runs the runbook's two validation commands:

```bash
curl -sS -i "$VIDEO_SDK_BASE_URL/api/signature"
curl -sS -i "$VIDEO_SDK_BASE_URL"
```

The first verifies that the signature/token endpoint responds, and the second verifies that the app page is reachable. She gets JSON from the first and HTML from the second, which are the expected results.

In a test session, she sees her own camera but not her colleague's. The runbook's fast decision tree maps the symptom "Only local video works" to a missing event-driven remote attach flow, so she looks there. The tree's other two branches would have sent her elsewhere. With no media stream at all, she would check the lifecycle order to confirm that `getMediaStream` comes after `join`. With join auth errors, she would look for a JWT claims mismatch or an expired token.